Delete Bundle Credential, the beta Claude API endpoint for removing a credential from a Claude Tag Bundle, has three error codes of its own under HTTP status 400. They are `bundle_attachment_not_supported`, `bundle_on_call` and `credential_read_only`. Each is returned in `error.details.error_code`. The last of the three applies to a read-only credential, one that is changed in claude.ai.